ShipHero MCP, a Claude marketplace plugin that connects Claude to a ShipHero account, provides six tools. Their names are:

- `shiphero_mcp_instructions`
- `shiphero_mutation_execute`
- `shiphero_query_execute`
- `shiphero_schema_describe`
- `shiphero_schema_search`
- `shiphero_schema_validate`

Every name begins with the prefix `shiphero_`. Three of the six continue with `schema`, and two end in `execute`.